Before an exam, a student might want flashcards, a study guide, practice questions, a simpler explanation or a problem worked through step by step. A busy week might call for summarized notes, a study schedule, a to-do list, an email draft or a presentation outline. A creative project might need brainstormed ideas, characters, storylines, analogies, metaphors or feedback on the writing. Claude for Education, reached through a university-sponsored account, covers all three kinds of need. University academic integrity policies still apply, so assignments meant for independent work are not to be handed to Claude.